**Q: Our provisioning script ran twice, and the second run got a 409 when registering the same bucket as External Storage. How do I get hold of the existing record?**

That 409 carries the code `storage_already_registered` in `error.details.error_code`. The Claude API's Create External Storage endpoint (beta, header `anthropic-beta: efs-2026-10-01`) returns it when your organization already has External Storage for that bucket and hasn't deleted it. To locate the entry, list the organization's External Storage and pick the one whose `provider_config.bucket_name` matches your bucket. A script that may run more than once can treat this code as a signal to do that lookup.